A token stored in git configuration, for instance an `http.extraHeader` value, can be readable to sandboxed commands in Claude Code even with the read block on. With `permissions.blockReadsOutsideWorkingDirectories` set to `true` (Claude Code v2.1.257 or later), global git configuration files are re-opened to those commands so that `git` still knows your identity. To keep a secret-bearing file closed, add the file's path to `sandbox.filesystem.denyRead`, since an entry there that covers the file takes precedence over the re-open every time.